# Decision guide: choosing how tools execute in the Anthropic Python SDK

Once a Python function carries `@beta_tool`, four choices determine how its calls are carried out.

**Who calls the tool?** To implement the call yourself, pass the decorated function straight to the beta Messages method:

```python
message = client.beta.messages.create(
    tools=[get_weather],
    max_tokens=1024,
    model="claude-sonnet-5-6",
    messages=[{"role": "user", "content": "What is 2 + 2?"}],
)
```

To have the SDK call it automatically, use the tool runner, `client.beta.messages.tool_runner()`. The remaining choices apply to the runner.

**Must `system` or `tools` change mid-run?** If so, create the runner with `thread=False`, because otherwise neither can change during a run. The default keeps the conversation in a message thread, while `thread=False` sends the whole history with every request.

**When should tools run?**

| Setting | Timing |
|---|---|
| Default | After your loop body for that reply ends |
| `run_tools_eagerly=True` with `stream=True` | As soon as the model finishes writing each call |

Eager execution suits calls that are harmless to repeat. A call that ran during streaming is irreversible, and if the reply is cut short afterwards or you replace the history, its result never reaches the model, which may ask for it again. Hold unsafe calls with `runner.defer_tool_call()`.

**Are toolsets involved?** A toolset call, such as a browser or computer action, also runs while the reply streams in eager mode. Its toolset's `confirm` is still asked before it runs. Holding one call of a toolset makes that toolset's later calls in the reply wait with it until the loop body ends. After one of them fails, the later ones are not run at all.